**What's the zero data retention status of Claude's automatic compaction, and how does the summary get from one request to the next?**

Threshold compaction, the beta feature (header `compact-2026-01-12`) in which the Claude API summarizes older context at a token threshold, is eligible for zero data retention (ZDR). One caveat goes with that: restrictions apply to Covered Models.

As for the summary, server-side compaction results are returned in the API response and round-tripped statelessly. In practice, the API hands you a `compaction` block containing the summary, your client appends the response to its messages, and the block travels back with your next request. The API then drops the content blocks that precede it and continues from the summary.